How long will it take, and can it be rolled back? A project manager at a wedding-planning marketplace asks both questions when a developer proposes tying the company's Azure subscription to its Anthropic organization.

The procedure is linking a cloud account, and it works for an AWS account, a Google Cloud project or an Azure subscription. It has three parts. First, you identify the account in Anthropic's Verification Portal by entering its ID. Second, an admin of the cloud account grants verification access by running a short setup in that cloud. Third, you verify the link in the portal.

The rollback answer is no, at least not on your own. You can't unlink a linked cloud account yourself, and you can't move it to another organization yourself. Either change goes through your account team or Anthropic support, so confirm the signed-in organization before you begin.